For a fantasy football site, a developer wants Claude to write scouting notes from raw player statistics. The first draft of the prompt mixes numbers, instructions and a sample note in one block, and the developer wants a clearer order for these pieces.

Anthropic's market intelligence prompt offers a pattern for constraining Claude with an example, meaning giving it a sample output to follow. State the role and task, supply the input in tags, introduce the sample with "Output following this example format:", and finish by naming the items to process "using this format."

```text
As a Scouting AI, your task is to analyze player statistics. Here is our player data:
<data>
{{DATA}}
</data>

Output following this example format:

<player>
  <name>Player Name</name>
  <outlook>A 30-word outlook.</outlook>
</player>

Now, analyze Player A and Player B using this format.
```

`{{DATA}}` marks the spot where the statistics are inserted.